An infrastructure engineer at a game-hosting company is asked to verify Claude Platform's Access Transparency events. He expects a proprietary format and a custom parser, and he would prefer to compute proofs himself rather than accept ones handed over by a server.

Both concerns are addressed by the format of the Access Transparency transparency log, a beta feature read through the Compliance API. The log follows C2SP tlog-tiles (https://c2sp.org/tlog-tiles), an open specification. Under it, a log is served as signed checkpoints, which are statements committing to all entries so far, together with static, cacheable tiles of hashes and entries. A client can fetch the hashes and work out every proof on its own. Because Anthropic's log uses this format, tooling written for the standard can parse its checkpoints, tiles, and proofs, so he can start from such tooling.